`CompactBeforeNextTurn()` in C# and Go asks the Claude SDK tool runner to perform on-demand compaction, the beta that replaces conversation history with a summary. The method is `compact_before_next_turn()` in Python, `compact_before_next_turn` in Ruby, and `compactBeforeNextTurn()` in TypeScript, Java and PHP. After the current turn and its tool calls complete, the runner sends the compaction request and replaces its history with the returned message. The runner doesn't add the `compact-2026-09-04` beta itself, so create it with that beta.

```go
runner.CompactBeforeNextTurn()
```